**The Configure page in Claude Tag**

The Configure page is where you tailor how Claude behaves in one specific Slack channel when you use Claude Tag (Claude in Slack). You reach it through the **Configure** link, which appears in the footer of any reply Claude posts in a channel. The link opens the page for the channel where that reply was posted, so the adjustments you make there concern that channel.